Posting a dependency report every Monday is a single recurring job that needs no surrounding conversation, and a standalone cloud scheduled task covers it. Fixing a flaky login test is a one-off job small enough for one session, so a cloud session that you start yourself is enough. Neither case calls for Claude Code Projects, the public beta on Pro, Max, Ultra, Team, and Enterprise plans that is meant for ongoing related work.